With a session ID and a subagent's thread ID in hand, Python code can inspect that thread of a Claude Managed Agents (beta) session, read what it did, and archive it:

```python
thread = client.beta.sessions.threads.retrieve(thread_id, session_id=session_id)
events = client.beta.sessions.threads.events.list(thread_id, session_id=session_id)
client.beta.sessions.threads.archive(thread_id, session_id=session_id)
```

Swapping `.events.list` for `.events.stream(thread_id, session_id=...)` streams the events instead. When only the session is known, `.list(session_id)` returns its threads. All five of these SDK methods sit in the `client.beta.sessions.threads` namespace.